Inference hooks is enabled once, at the organization level. From that single configuration, Anthropic's inline data loss prevention feature applies to Claude Enterprise surfaces such as chat, Claude Code and Cowork, along with additional Claude Enterprise products. It also reaches tool calls made through MCP connectors, skills and plugins. Anthropic made the feature available to Claude Enterprise customers in beta on August 5, 2026.